**Q: I'm writing a small wrapper around the Claude API call that validates an external key against our KMS. How do I tell it which key to test, and is there any limit I should enforce on the input?**

You identify the key in the URL. The Validate External Key endpoint has a single path parameter, `external_key_id`, a string that holds the ID of the External Key:

```
POST /v1/organizations/external_keys/{external_key_id}/validate
```

The parameter has a maximum length of 2048, so your wrapper can reject anything longer before it sends the request. In a shell command, the ID can come from a variable, which gives a URL such as `https://api.anthropic.com/v1/organizations/external_keys/$EXTERNAL_KEY_ID/validate`.